The write-spec skill in Anthropic's product-management plugin, part of the knowledge-work-plugins GitHub repository, sorts the requirements of a product requirements document (PRD) into three tiers. Must-Have (P0) items form the minimum viable version, and the feature cannot ship without them. Nice-to-Have (P1) items significantly improve the experience, but the core use case works without them, and they often become fast follow-ups after launch. Future Considerations (P2) are explicitly out of scope for v1. They are written down anyway so that accidental architectural decisions do not make them hard to build later.